**Q: Something feels off with my Claude Code setup. Is there a self-check I can run? I'm a bit nervous about it rewriting my config behind my back.**

Run `/doctor` at the Claude Code prompt. It's a bundled skill that performs a setup checkup, diagnosing issues and fixing them if you agree. Claude reports its findings first and asks for your confirmation before it changes anything.

If you only want installation diagnostics and no session at all, use the terminal command instead:

```bash
claude doctor
```

`claude doctor` is read-only and runs without starting a session. Note where each one goes: `/doctor` is typed at the Claude Code prompt and can make fixes, while `claude doctor` is typed in your terminal.